**Reviewing request code for an app that counts on watermarked output**

If watermarked text matters to an application that calls Claude with an OpenAI SDK, its requests deserve a check for two sampling parameters. On some models, the OpenAI SDK compatibility layer might return text without Claude's text watermark when either parameter departs from the Claude API's default value. Sending neither one avoids that cause. The parameters to delete are `top_p` and `temperature`.